A developer of an astronomy night-sky planner set `NO_COLOR` in his shell months ago because he likes plain text. Today he is pairing with a colleague who reads highlighted JSON faster, and he wants color back for one command only.

The `ant` CLI, the Claude API's command-line tool, has two global flags for this: `--color` turns colored output on and `--no-color` turns it off. Either one overrides the `NO_COLOR` environment variable, so his shell setting can stay:

```bash
ant models list --format json --color
```

The `FORCE_COLOR` variable is stronger, and neither flag overrides it. If `--no-color` ever seems to have no effect, that variable is the thing to check. With no flags or variables involved, standard output is colored only when it goes to a terminal, so piped or redirected output is plain.